An industry scientist preparing an internal review struggles to explain two things: what kind of contribution her project makes, and how months of experiments led from one to the next. Skill 8, Integration and Synthesis, in the Bio-Research plugin's scientific-problem-selection skill (anthropics/knowledge-work-plugins) gives a frame for each, as elements of a research story. For the new idea or approach, it asks for an angle: perturbation, measurement or theory, and within that, logic or technology. She states which one describes her work. For the iteration element, it supplies a loop: "we wondered X → did Y → found Z → interpreted as W". She writes each round of experiments in that form, naming the question, the action taken, the finding and the interpretation, so the reviewers follow her reasoning step by step.